An application that sends text together with images and needs a text answer fits the input and output types of Claude Opus 4.6. Two size limits shape such a request. The model's context window holds 1M tokens, and a response on the synchronous Messages API can run to 128K tokens at most. Both numbers are part of the specification of Claude Opus 4.6, Anthropic's legacy Opus model.